`client.beta.organization.workspaces.rate_limits.list` is the Python SDK method that reports the rate limits of one workspace through the Claude Admin API. It takes the workspace ID as its argument:

```python
client.beta.organization.workspaces.rate_limits.list(workspace_id)
```

The underlying request is `GET /v1/organizations/workspaces/{id}/rate_limits`, and the `ant` CLI command for it is `ant beta:organization:workspaces:rate-limits list`.